**Q: Am I right that the Zoom plugin's zoom-mcp skill has just one workflow for getting transcripts and summaries?**

No, it has two. The zoom-mcp skill in the partner-built Zoom plugin for Claude lays out two paths for transcript and summary retrieval through the Zoom MCP server, and each path is a pair of tool calls made in order.

Path 1 is semantic search and meeting assets: call `search_meetings` first, then `get_meeting_assets` for the meeting you pick. Path 2 is recording-oriented retrieval: call `recordings_list` first, then `get_recording_resource`.

Path 1 begins by finding a meeting and ends with the assets linked to it. Path 2 begins with a list of recordings and ends with the recording resources for one meeting.